**I'm building a metrics dashboard with Claude Code, and honestly my chart colors are a mess. Is there anything built in that helps with chart design?**

Try the `/dataviz` skill, which Claude Code 2.1.198 added on July 1, 2026. It gives design guidance for charts and dashboards, and it includes a runnable color-palette validator, which fits your color problem directly. Invoke it as a slash command with your request:

```
/dataviz help me choose and check a color palette for my metrics dashboard
```

The skill's scope covers both individual charts and whole dashboards. If `/dataviz` is not available in your session, run `claude --version` and make sure that you have 2.1.198 or a later release.